Standard, Batch and Priority Tier are the three service tiers Anthropic offers for the Claude API, a feature now marked legacy. Each has its own fit. Standard is the default and covers everyday use cases, from a pilot through scaling up. Batch is best for asynchronous workflows, either ones that can wait or ones that benefit from running outside your normal capacity. Priority Tier is open only to organizations holding an existing capacity commitment, which Anthropic no longer sells.